At a tram operator, timetable planners may publish schedule changes, while the rest of the staff use Claude for other work. The developer announced the new publishing tool only in the planners' chat channel and hoped that nobody else would find it.

Keeping it quiet isn't a control. The tool's MCP server sits behind an MCP tunnel in Claude Enterprise, where a route is the path along which the proxy forwards requests to an internal server. Claude can call a route on behalf of any member of the organization.

To limit which members use the publishing server, restrict access on that server. Require OAuth sign-in there, as the MCP authorization specification describes, and have the server admit only the planners. The tunnel doesn't authenticate to your MCP servers, so the decision about who may publish has to be made by the server itself.